# Runbook: stopping a Message Batch that was sent with the wrong prompt

**Situation:** A content-generation job went to the Message Batches API, Claude Platform's asynchronous interface for bulk Messages requests, with an outdated system prompt. The batch is still processing and should be stopped. The steps use the Python SDK.

**Step 1: Send the cancel call.** The cancel endpoint accepts a batch that is currently processing, and the SDK method returns the batch object.

```python
import time
import anthropic

client = anthropic.Anthropic()
MESSAGE_BATCH_ID = "msgbatch_01HkcTjaV5uDC8jWR4ZsDV8d"

message_batch = client.messages.batches.cancel(MESSAGE_BATCH_ID)
print(message_batch)
```

**Step 2: Confirm that the cancellation started.** Right after the call, `processing_status` reads `canceling`. In Anthropic's example response for a two-request batch, `cancel_initiated_at` holds a timestamp, `ended_at` and `results_url` are both `null`, and `request_counts` still shows both requests under `processing`. Such a response confirms that cancellation has begun, not that it is finished.

**Step 3: Wait for it to finalize.** Use the loop that you would use for a normal completion.

```python
while True:
    message_batch = client.messages.batches.retrieve(MESSAGE_BATCH_ID)
    if message_batch.processing_status == "ended":
        break
    time.sleep(60)
```

**Step 4: Sort out what already ran.** The final status of a canceled batch is `ended`, the same value that a completed batch reaches. Requests that were processed before the cancellation might have results, so some text written from the outdated prompt can exist. Stream the results with `client.messages.batches.results(MESSAGE_BATCH_ID)` and match each one to its input by `custom_id`, because the order isn't guaranteed. A result of type `canceled` means that the request never reached the model and isn't billed.

**Step 5: Resubmit** the requests with the corrected prompt as a new batch.